A hand-written agent loop for the Claude Messages API makes two separate decisions after every response: whether to send another request, and whether to execute tools. Sending again is right in more cases than executing. A turn paused by the server-side tool loop needs another request but no tool execution from you, and so does a compaction pause when `pause_after_compaction` is set. In terms of `stop_reason`, continue on `tool_use`, `pause_turn` or that conditional `compaction`, and execute on `tool_use` alone.